**Which parameters must I strip from an on-demand compaction request?**

*I clone my normal request, add the `compaction` field, and it gets rejected. My normal calls use a structured output format and force a tool. Related?*

Yes. The Claude API refuses an on-demand compaction request (beta `compact-2026-09-04`) that carries any of these:

- `output_config.format`
- `stop_sequences`
- a `tool_choice` of type `any` or `tool`

Your clone has two of the three. Remove them from the copy before adding `"compaction": {"type": "summarize"}`, and check for `stop_sequences` while you are there.

Don't strip more than needed: the compaction request still runs on the conversation's model, under its `system`, `tools` and `thinking` settings. The tool definitions stay in place, and only the forced `tool_choice` goes.